The Patrick J. McGovern Foundation used an Excel-based process before it built Grant Guardian, its Claude-powered financial review tool. Staff were trained to extract specific financial metrics, but they frequently met edge cases that required individual judgment calls. Nick Cain, Vice President of Strategy & Innovation, recalled people noticing a different date cutoff and adjusting a number with back-of-the-envelope math. He said this was reasonable, "but the next person wouldn't necessarily make the same decision."